**Design note: who sees what when a Claude artifact is shared**

This note concerns a sprint board built as a Claude artifact that reads Asana tasks and stores comments. Connected apps and storage both need a Pro, Max, Ultra, Team, or Enterprise plan, on Claude on the web or desktop.

**Starting state.** The board is private to its maker until it's shared.

**App data.** Sharing or publishing the board doesn't hand over the maker's Asana connection, since each person connects their own apps. Live sharing is the exception: it displays results from the connection of the editor who shared the artifact.

**App permissions.** On the first occasion the board needs Asana, Claude shows the apps and tools involved and asks the person to approve them. They can turn individual tools off, and that selection persists for later uses of the board. Where the organization has marked a tool "Needs approval," the request returns every time the artifact uses that tool, unless "Always allow" is offered and chosen.

**Stored data.** The builder assigns each kind of data to one of two storage types. Personal storage gives everyone private data of their own, which suits draft notes. Shared storage gives everyone the same data, which suits team comments. Because the board uses shared storage, Claude shows each first-time user a confirmation that their data will be visible to others using it.

**Guidance for users.** The builder made the personal-or-shared choice, so anyone about to enter something sensitive should first check whether the artifact uses shared storage.